**`version` in Delete Skill Version**

`version` is the string path parameter that tells the Claude API's Delete Skill Version endpoint (beta API reference) which skill version to delete in `DELETE /v1/skills/{skill_id}/versions/{version}`. It identifies the version by its version ID. One exception applies: a request that carries the `skills-2025-10-02` beta header addresses versions by their Unix epoch timestamp instead, such as "1759178010641129".